Grace is opening a new sales territory and requests a plan for a small company her firm has barely touched. The result is short, with no list of stakeholders and no risks, and she asks whether to rerun it.

A short plan is the intended result when Common Room returns sparse data for an account. The Common Room plugin's `generate-account-plan` command, in Anthropic's `anthropics/knowledge-work-plugins` repository, tells Claude in that case to produce an abbreviated plan covering only the sections with real data, and not to generate a full plan from minimal input. Stakeholder Map, Engagement Analysis, Opportunities and Risks are each omitted entirely if no data supports them.

The command gives its reasoning: "a short honest plan with gaps clearly noted is far more useful than a comprehensive-looking plan built on fabricated details." Grace's missing sections indicate that no data supported them.